A Lead Maintainer in the Model Context Protocol (MCP) project holds three privileges, as listed in SEP-2148, the MCP Contributor Ladder created on 2026-01-15. First, a Lead Maintainer may act alone in cases where Core Maintainers would need multiple approvals. Second, the role has veto authority that covers any decision. Third, a Lead Maintainer can appoint a successor, which matters because succession is the only way the role is assumed.